**How a Python MCP server accepts or rejects a bearer token**

A client that presents an unacceptable token to a Model Context Protocol (MCP) server should receive a `401` challenge. With the MCP Python SDK, the server's code triggers that response by handing back `None` from its verification method, and it accepts a token by handing back an `AccessToken` object instead. The method has this signature:

```python
async def verify_token(self, token: str) -> AccessToken | None:
    ...
```

It is defined on a subclass of `TokenVerifier`, which is imported along with `AccessToken` from `mcp.server.auth.provider`.